When a science teacher plan runs past its 5-page cap, the most common cause is a Worksheet tasks line that restates what a worksheet contains where it should only name the tasks. Cuts are to come first from the phase and tier sections, ahead of the closers (Why this works and Next Steps), and the two items "Why this works (1)" and "Why this works (2)" must stay. This trimming order is given to Claude by the science reference of the `k12-lesson-differentiation` skill in anthropics/k12-teacher-skills.